**Q: Quick one: two Anthropic tools on the Claude API can click around a user interface. What decides between them?**

The deciding factor is where the work takes place. A task that never leaves a web browser belongs with the browser use tool, declared as `browser_toolset_20260801`, because it is the closer fit for webpages. The computer use tool, `computer_toolset_20260801`, operates a full desktop and is the one to reach for when nothing narrower fits. Typical cases are legacy software that has no API, steps that need visual verification, and workflows that span several desktop applications. Filling in a web form therefore points to browser use, while moving data between two desktop programs points to computer use.